# Questions and answers: dates in skill usage analytics

These answers apply to `GET /v1/organizations/analytics/skills` in the Claude API, which serves Claude Enterprise organizations through an API key with the `read:analytics` scope.

**Should a request use `date` or `starting_date`?** Use `date` for one day and `starting_date` for a range, and send only one of them. Both are UTC dates in YYYY-MM-DD format, no earlier than 2026-01-01.

**Does a range return a row per day?** No. `starting_date` is the inclusive start of the range and enables rollup mode, which yields one row per entity aggregated over all the days covered.

**Is the `ending_date` day included?** It is excluded. The following request covers March 2 through March 8.

```http
GET /v1/organizations/analytics/skills?starting_date=2026-03-02&ending_date=2026-03-09
```

`ending_date` is valid only with `starting_date`. It can be no later than today and no more than 366 days after the start.

**What happens when `ending_date` is omitted?** It defaults to today. That value is resolved once, when the first page is served, and reused for the rest of the pagination sequence, so later pages cover the same window.

**Are range values the sum of daily values?** They are for addable counters. A distinct count is never summed where summing could double-count. Depending on the field, its range value is recomputed exactly over the window, approximate (typical error under 2%), null, or an exact per-day sum in the case of creation-event counts, whose daily values cannot overlap. The field's own description states which.

**How recent can the data be?** It typically lags by 1 day, varying by query. A too-recent date produces an error naming the latest available day, and figures may shift by a few percent over the following days.